**My understanding is that the Claude Console Playground shows the actual request behind each run, so I don't have to reconstruct it when I move to code. Correct?**

That is correct. Every run in Playground, the Claude Console tool once known as Workbench, shows the full SDK request and the API response. Anthropic's changelog entry "Workbench is now Playground" draws the consequence directly: "because each run shows the full SDK request and the API response, what works there carries straight into your code." Since Playground supports every Messages API parameter, you can settle on a configuration there, check the response, and take the displayed request as the basis for your implementation.